**Getting `internalAccountId` for a TRES Finance rollup rule**

A rollup rule's `internalAccountId` is the integer `id` of a wallet, so the wallets have to be fetched first. A singular `platform` field does not exist on TRES Finance wallets; a query should ask for the list `platforms` and the string `parentPlatform` instead. Both appear in the inventory query used by the tres-rollup-rules skill of the TRES Finance plugin for Claude Code:

```graphql
query Wallets { internalAccount { totalCount results { id name identifier parentPlatform platforms balancesCount status } } }
```